An application that already indexes its tools with embeddings can use that index to pick the tools Claude loads in the Claude API. The built-in tool search variants don't offer embedding-based retrieval, so the application exposes its own search tool and answers Claude's call to it like this:

```json
{
  "type": "tool_result",
  "tool_use_id": "toolu_your_tool_id",
  "content": [{ "type": "tool_reference", "tool_name": "discovered_tool_name" }]
}
```

References returned this way get the same expansion as those from Anthropic's search. The approach is called a custom tool search implementation.